**I've set every safety option the toolset constructor offers. Am I finished?**

You're halfway. The beta browser toolset in Anthropic's Python and TypeScript SDKs has six safety steps, and the SDK applies only three: the URL policy, upload and download confinement, and `confirm` gating. The remaining three are up to your driver, the code that operates the browser, and your deployment:

- Intercept requests in the driver and check each one with the same rules as your URL policy.
- Put egress policy on the container, so the network blocks what the driver can't see.
- Isolate the browser host in a dedicated container or VM for each session.

Complete all six before pointing a driver at anything other than a throwaway browser.